**What a passing Inference hooks test leaves unproven about files**

An AI security server can return a valid verdict in claude.ai's connection check and still be unprepared for the beta file checks in Claude Enterprise Inference hooks. Whether it examines file frames, which those file checks send, and whether it takes in large request bodies both remain open questions afterward. All that has been established is that the server replied. The reason is that **Test connection** transmits only a synthetic prompt and never includes a file frame.